**I've just started in a sales role and my manager mentioned that we have Salesforce hooked up to Claude. What would I actually do with that day to day?**

The claude.com changelog names four things the Salesforce in Claude plugin lets you do from Claude. You can research accounts, get ready for calls, check your pipeline, and update Salesforce. A day might include looking into an account, preparing for a call with that customer, and then making an update in Salesforce from Claude afterward. The last item means that the plugin can make changes in Salesforce as well as look things up. It's available on Claude Team and Enterprise plans.